A machine learning researcher runs one Claude Code session on a lab workstation for training scripts and another on her laptop for the evaluation code. Whenever one session turns up something the other needs, she pastes it into a note and carries it across by hand.

Claude Code has a feature for this, called cross-session messaging. It works with Remote Control, the feature that connects claude.ai/code or the Claude app to a Claude Code session running on a local machine. With cross-session messaging, the same Remote Control connection also carries messages between her own sessions on different machines.

In an existing session, Remote Control is turned on with:

```text
/remote-control
```

Remote Control is available on Pro, Max, Ultra, Team and Enterprise plans, and API keys are not supported. On Team and Enterprise, an Owner must first enable the Remote Control toggle in Claude Code admin settings.